A washout period before enrollment should be specified for participants who previously took a medication that the trial prohibits. As examples of such medications, strong CYP450 inhibitors or inducers are barred if drug-drug interactions are expected, chemotherapy is barred unless it is specified as a combination, and immunosuppressive agents are barred apart from stated exceptions for managing immune-related adverse events. Other investigational agents are on the list too. These examples guide the prohibited-medications part of protocol Section 6.6 in the clinical-trial-protocol skill, found in Anthropic's GitHub repository anthropics/healthcare.